**Total beginner here. I want Claude's agent sessions to execute on machines I run. Is there a standalone "workers API" I should be searching for?**

Look for the Managed Agents API, which is the API that supports self-hosted workers. A worker is a process that you deploy. It claims work from a queue, either by polling continuously or by waking on a `session.status_run_started` webhook, and it runs the session in its own process or launches a sandbox for it.

Managed Agents is in beta on the Claude API and on Claude Platform on AWS, and it requires the `managed-agents-2026-04-01` beta header. You can run workers with the `ant` CLI or with the Python, TypeScript or Go SDK, though only the SDK workers can be triggered by webhooks.